# Handover memo: the product-tagging batch job (Claude API, PHP SDK)

To whoever maintains this job next,

The job sends many tagging prompts to Claude together as a message batch, through `$client->messages->batches` in the PHP SDK. Four details are easy to break while editing it.

**The ID key has two valid spellings.** Each request carries an ID that we choose, and older parts of the code write it as `custom_id` while newer parts write `customID`. Either is fine, so there is no need to unify them. Please don't "tidy" them into `customId`, with a lowercase `d`. The SDK transmits that key exactly as typed, and the request leaves without a `custom_id`.

```php
['customID'  => 'sku-101', 'params' => $params],  // works
['custom_id' => 'sku-102', 'params' => $params],  // works
['customId'  => 'sku-103', 'params' => $params],  // no custom_id is sent
```

**Reading has only one spelling.** Whichever valid key went into the request, the result entry exposes the ID as `$entry->customID`. The `sku-102` request above comes back under that property too.

**Position means nothing.** Results may arrive in any order, so the fifth result isn't necessarily the fifth product. We key everything by ID:

```php
$bySku = [];
foreach ($client->messages->batches->resultsStream($batch->id) as $entry) {
    $bySku[$entry->customID] = $entry->result;
}
```

**If the job ever needs a beta feature,** switch to `$client->beta->messages->batches`. The names there are identical to the ones used above, so the points in this memo about `customID` carry over. The addition is a `betas:` argument, which `create()` accepts on submission and `resultsStream()` accepts when reading results.